Kwame, the Primary Owner of an architecture firm's Claude Enterprise organization, wants one upper limit on how hard a given model works per reply, and he wants it to hold for all staff. He expects to edit each of the firm's custom roles by hand.

An organization-level effort cap spares him that. Effort is the computation members can apply per response, and the organization's cap applies to every member and is the highest level any custom role can allow. In Organization settings > Models, he does the following:

1. Under Model access, find the model.
2. Click the effort level dropdown and select the maximum level.
3. Click "Save."

If a custom role has an effort cap higher than the new organization cap for that model, the role's cap is lowered to match. Some models don't support effort level settings at all.